**`isn't being saved` from `/branch` or `/fork` in Claude Code**

The phrase `isn't being saved` can show up in the output of a Claude Code command such as `/branch` or `/fork`. It is one of the session saving warnings, and it tells you that Claude Code is not saving the conversation. To keep a copy of the conversation anyway, run the `/export` command.

```text
/export
```